Several hours of work and deep gRPC knowledge per service is what one company-wide change at Spotify would have cost in many cases if done by hand. Instead, Spotify used Claude to automate most of the implementation and left its engineers with the review. Anthropic's Claude Agent SDK case study offers this as an example of platform teams starting projects once too costly and complex to undertake. The breaking change in question was enforcing explicit context propagation across all of Spotify's Java gRPC services.